Woken again by an alarm that could have waited for breakfast, an on-call engineer asks how anything could sort urgent alerts from harmless ones while she sleeps. In Anthropic's CI on-call setup, built on Claude Tag and described by Sachin Malhotra on August 18, 2026, Claude monitors every relevant alert in each alert channel. It goes through the criteria in a root file named oncall.md to determine whether the alert can wait until morning or the on-call engineer needs a page. Malhotra offered an example of what a rule could be once tuned from analyzing the data:

```
If the error rate is greater than 2% for longer than 5 minutes AND it's not a known deploy window, page the on-call otherwise write it to lessons.md.
```

The lessons.md file is the team's running markdown log of resolved incidents.